A distribution that lacks a NOTICES file or a LICENSE has left a permissive license's attribution requirements out of the build. A copyleft package pulled in through another dependency may or may not trigger obligations, depending on how the library is consumed. Both situations get the same grade, 🟡 Medium, which ranks below Critical and High and above Low on the severity scale used by the `/oss-review` skill in Anthropic's claude-for-legal ip-legal plugin.